When PDFs use up the usage limit, or when a user wants a PDF link summarized, a paper or report read, or a question about a PDF answered, the PDF Token Saver plugin in the Claude marketplace has a component described for those jobs. According to its description, it should be used for every PDF link, whether there is one or several, and also for reading an attached scan. The component is named pdf-token-saver.